**Latency advice must be under `build-with-claude` with the other Claude how-to material. Why can't I find it there?**

The dedicated page is filed elsewhere. Reduce Latency sits under the `test-and-evaluate/strengthen-guardrails` path of the Claude Platform docs:

```bash
curl https://platform.claude.com/docs/en/test-and-evaluate/strengthen-guardrails/reduce-latency.md
```

Two things are on it: the ways to reduce latency, and how to measure latency. The `.md` ending means that the command above returns Markdown. If your question is really how Claude models compare with one another on speed, the Models Overview page at `https://platform.claude.com/docs/en/about-claude/models/overview.md` gives comparative latency for all of them.